**Add an introductory line before a handoff note**

Say an orchestration layer inserts a handoff note into a Claude Opus 5.6 conversation the moment tool results come back. Sent bare, the note might be ignored by the model. Putting an opening line ahead of it that introduces the text, such as "The following is a handoff note for this task," is the recommended fix. The same goes for a decision passed along this way. The case in question is a system message that sits right after tool results in the Messages API.